# Timeline: before, at and after the save that enables EFS

The save that turns on Enterprise Frontier Safeguards (EFS, in beta) divides setup into three periods. This timeline applies to Claude Models on Google Cloud (Anthropic managed).

## Before the save

EFS gets its own new workspace, created on the Claude Console's Workspaces page (platform.claude.com/settings/workspaces) even when other workspaces exist. The Default Workspace is ineligible. When the creation screen lets you select the **Enterprise Frontier Safeguards** card, you pick it there, along with your bucket under both storage settings and any key. When it doesn't, and the organization has no Legacy Zero Data Retention (ZDR) arrangement, you create the workspace and make those selections on the Data retention page, saving a single time at the end.

In a second tab, open the Compliance page (platform.claude.com/data-controls/compliance) and check that the **Compliance API** toggle is on. The workspace receives no requests during this period.

## At the save

Saving or creating the workspace with your bucket makes the Claude Console turn off Anthropic Human Review, which is never on for a workspace that uses EFS.

## After the save

The setup check is the first stage at which requests go to the workspace, and it starts with test requests. Keep the Compliance API on from here forward. A request sent while it's off might end up without a Transcript, even once the API is turned on again.

When the Human Review change takes effect, the small, specialized team at Anthropic stops reviewing the workspace's new prompts and responses, and your team reviews Safety Cases. The 7 days to respond are counted from the moment Anthropic sends a Safety Case, so monitor the bucket.